**Messages 1–5 are off being summarized and my user sends more, so I'm up to message 8. Those new replies include thinking blocks. Are they automatically safe?**

Not automatically. In background compaction (beta, header `compact-2026-09-04`), the Messages API summary is written while your conversation keeps going, and turns that arrive in that window are kept turns. After the swap, your history is the compaction block followed by messages 6 to 8. If you send thinking blocks back on a Claude model with preserved thinking, the thinking in those kept turns is valid only while the conditions for kept thinking hold. Timing matters too: send the swapped history on the first request after the block arrives, so that thinking produced during the summary stays valid.